**Q: We've got a pile of old feature flags in GrowthBook that nobody wants to touch, partly because the code still refers to them. Can the GrowthBook Skills plugin help us get rid of them?**

According to its listing in the Claude plugin marketplace, it can. The listing says the flag management skills in GrowthBook Skills "safely archive or delete stale flags with automated code-reference inlining," so both archiving and deletion are options, and inlining the code references is automated. The command for safely removing stale flags is:

```
/growthbook:flag-cleanup
```

If you first need to work out which flags are stale, the plugin's discovery skills surface cleanup candidates based on staleness criteria.